Some entries on a chess club's calendar are weekly ladder nights with many players, and others are one-off reminders with nobody invited. The developer wants a single booking function for Claude in which guests and repetition can be left out.

A Claude tool's `input_schema`, the JSON Schema describing its arguments, separates what is available from what is mandatory. The `create_calendar_event` tool in the Claude Platform tutorial "Build a tool-using agent" has `"type": "object"` at the top level and five `properties`. Only the names in `required` are mandatory, which leaves `attendees` and `recurrence` optional. In Python, with those two definitions abbreviated:

```python
"input_schema": {
    "type": "object",
    "properties": {
        "title": {"type": "string"},
        "start": {"type": "string", "format": "date-time"},
        "end": {"type": "string", "format": "date-time"},
        "attendees": {...},
        "recurrence": {...},
    },
    "required": ["title", "start", "end"],
}
```

A solo reminder then needs just a title, a start and an end.